The `organization_id` argument of the Anthropic Terraform provider's `anthropic_beta_plugin_marketplaces` data source is restricted for most keys. Unless the key is a `read:org_audit` or `read:compliance_org_data` key created for all of a parent organization's linked organizations, it may pass only its own organization's ID, and naming another organization returns a 404. The argument is optional in the schema, but a key with no organization of its own must always pass `organization_id`.